# Code review: a recovery script for a self-hosted Managed Agents server

A teammate submitted a shell script that unpauses an agent on the team's self-hosted Claude Managed Agents server right after its tool list was trimmed. The whole script was one request, beginning with this line:

```bash
curl "https://api.anthropic.com/v1/agents/agent_local_011CYm1BLqPXpQRk5khsSXrs/unpause" \
```

**Blocking: wrong host.** This address sends the server's API key, or your token, to Anthropic. Requests for a self-hosted server belong at `$ANTHROPIC_BASE_URL`, including ones copied from other Claude documentation. The corrected call is:

```bash
curl "$ANTHROPIC_BASE_URL/v1/agents/agent_local_011CYm1BLqPXpQRk5khsSXrs/unpause" \
  -sS \
  --fail-with-body \
  -X POST \
  -H "x-api-key: $ANTHROPIC_API_KEY" \
  -H "anthropic-version: 2026-10-21" \
  -H "anthropic-beta: managed-agents-2026-04-01"
```

A successful response is the agent object with `status.type` equal to `active`.

**Blocking: old sessions still have the removed tools.** Changing the agent doesn't alter existing sessions, which hold on to their starting tools. Update each session's tools while the agent is `paused`, or archive the session.

**Blocking: suspect sandboxes.** Nothing here stops them. A sandbox that is still running can get Git and gateway access back, so stop each one you suspect before unpausing.

**Needs a step: files.** Idle time can keep counting during a pause, and a session beyond its idle limit can lose `/workspace` shortly after the unpause. As an administrator, reset the idle time just before unpausing with a no-change update, shown here in Python:

```python
client = Anthropic()

for session in client.beta.sessions.list(
    agent_id="agent_local_011CYm1BLqPXpQRk5khsSXrs", statuses=["idle"]
):
    print(session.id, client.beta.sessions.update(session.id).updated_at)
```

**Needs a step: schedules.** Scheduled deployments will launch sessions again once the agent is active. Pause or archive the unwanted ones first.